A platform engineer runs Claude Code infrastructure for his company. His monitoring counts how many agents and MCP resources get mentioned in prompts, and he has also seen several copies of one environment's orchestrator check for work at the same instant.

Claude Code 2.1.293 changed both areas. OpenTelemetry `claude_code.at_mention` logging was changed to emit at most 100 agent events and 100 MCP-resource events each time a prompt is read, so his per-prompt counts top out at those numbers. For the self-hosted runner, the orchestrator was changed to sleep 4 to 6 seconds between polls instead of a constant 5. The stated purpose is that several replicas for one environment stop polling at the same moment. On 2.1.293 he should expect gaps between polls in that 4-to-6-second range rather than a steady 5.